A model with a lower price per call can end up costing as much or more if it takes extra turns or fails more often. For that reason, commerce agent teams are advised to compare candidates on what a completed task costs. If two options finish close together and the cost suits both per-task economics and latency, the more intelligent one is the recommended pick, on the grounds that adoption and retention follow quality. This advice is from Anthropic's commerce agents guide, published September 2, 2026.